**Zoom Whiteboard MCP endpoint in the Zoom plugin**

`https://mcp-us.zoom.us/mcp/whiteboard/streamable` is the Zoom Whiteboard MCP (Model Context Protocol) endpoint from which the Zoom plugin took its whiteboard tool catalog. The Zoom plugin is a partner-built Claude plugin in Anthropic's knowledge-work-plugins GitHub repository, made for planning, building and debugging Zoom integrations. Its Whiteboard MCP tools reference describes the catalog as the current `tools/list` result from this address, meaning the list of tools that the server returned when asked what it offers.

```
https://mcp-us.zoom.us/mcp/whiteboard/streamable
```